Until the Parakeet and Apple Speech helpers support secure byte transport, a retained preference for either one resolves to Whisper. Transcription runs on the user's machine through sealed local whisper.cpp, and those on macOS 26+ can optionally add on-device summaries from Apple Foundation Models. This is how speech and summaries are processed in Minutes Conversation Memory, a Claude marketplace plugin for recording meetings, memos and dictation.